Ten core figures are gathered for a peer comparison: five operating ones (Revenue, Growth, Gross Margin, EBITDA, EBITDA Margin) and five valuation ones (Market Cap, Enterprise Value, EV/Revenue, EV/EBITDA, P/E), where EV stands for Enterprise Value. Further metrics depend on the industry being studied. When MCP (Model Context Protocol) sources are available, Claude is instructed to prefer them for this data. That data-gathering rule and metric list belong to the `/comps` command in Anthropic's GitHub repository anthropics/financial-services.